**Passing a version and a workspace ID when creating a Skill**

A request that creates a Skill through the Claude API can carry a version string and a workspace ID in its headers, and neither is required. A value such as `2026-10-21` goes in the header named `anthropic-version`. The workspace ID goes in the header named `anthropic-workspace-id`. These two optional string headers are the ones that the Create Skill endpoint (`POST /v1/skills`) lists.